**Comparison: choosing an inference geography in the Messages API and in Claude Managed Agents**

Both products use the name `inference_geo` for the geography where model inference runs, and the parameter is supported on Claude 4.6 and later models. They attach it at different levels.

| | Messages API | Claude Managed Agents |
| --- | --- | --- |
| Where it is set | On any `POST /v1/messages` call | In the agent's model configuration |
| What it covers | That single request | Model requests for sessions running the agent |
| If it is not set | The workspace default applies | The workspace default applies on each request |
| Override | A request can replace the workspace default with another allowed geo | A session can replace the pin at session creation |

A Messages API developer therefore decides per call or per workspace. A Managed Agents developer can decide per workspace, per agent or per session.

Inference geo is only half of data residency on Claude Platform. The other setting, workspace geo, is independent of it and controls where data is stored at rest and where endpoint processing occurs. Nothing in the table changes workspace geo.

Managed Agents adds one further option, the self-hosted sandbox. It keeps tool execution and the sandbox filesystem on infrastructure that the customer controls. Attached memory stores are an exception: their contents remain stored by Anthropic and are copied to the sandbox for the session.

Data residency is a stable feature. It is eligible for zero data retention (ZDR), with restrictions that apply to Covered Models.